**I'm happy to let Claude do nearly everything on a project, but I don't want it deciding what my results mean. Is that a sensible arrangement?**

It matches a role called "You in the middle" in AI Fluency for Scientists, a beta course on Claude Academy. In that role you keep the one step where your judgment matters most, and you protect it. The course's example workflow has exactly your split: you interpret the results, while the AI frames the question, searches the literature, plans the analysis, runs the analysis and drafts the write-up. It is one of five roles the course describes, none of which counts as best, and in all of them the accountability for the work stays with you.